**Sonnet 5 still classifies after pointing the Sonnet variable at a newer model**

A Claude Code session can have Claude Sonnet 5.5 or later, or Opus 5.5 or later, named in an environment variable and still send auto mode's classifier requests to Sonnet 5. That is the defined behavior of `ANTHROPIC_DEFAULT_SONNET_MODEL`. Where that variable determines the classifier, the model that checks actions in place of your prompts, its value is used unless it is one of those newer models, and then Sonnet 5 takes the job.